**Quick one: URL syntax for tags set on chats and sessions?**

Take the project tag forms and write `claude_apps` where they have `claude_project`. Both the Claude usage endpoint and the cost endpoint accept them in beta, with the header `analytics-usage-cost-2026-08-24`. The first line groups by the tag, and the second filters by a value:

```
group_by[]=tags.claude_apps[cost_code]
tags[claude_apps][cost_code][]=CC-4410
```

Replace `cost_code` and `CC-4410` with your own key and value. A group-by value starts with `tags.`, while a filter starts with `tags[`. Filter keys and values are part of the URL, so they can appear in request logs. Grouping by the tag and reading that value's rows keeps the value out of the URL, but the key is still there.